**Update Bundle (Claude Tag API, beta)**

Update Bundle changes the name, description or instructions of a Claude Tag Bundle, an object that can be attached to Slack channels and workspaces. It is a partial update, so any field missing from the request keeps its value. Sending null or an empty string for `description` or `instructions` clears that field.

```
POST /v1/organizations/claude_tag/bundles/{bundle_id}

{"description": null}
```

New instructions apply to sessions that start after the change. A session that is already running continues with the instructions it had when it started.